**Troubleshooting connector sign-up with Claude**

These entries apply to signing in with Claude, a beta service through which new users can sign up for your product while adding your connector.

**The Continue with Claude dialog box never appears for my listing.** That is the starting state. The dialog box stays off until you test it and ask Anthropic to turn it on. To exercise the flow earlier, add your test server to Claude as a custom connector, connect it, append `&idp_hint=claude` to the URL at your authorization endpoint, and reload. Click the button on your **Continue with Claude** page if you have one.

**My authorization endpoint redirects before I can edit the URL.** Open the browser's network panel and copy the endpoint's URL from there.

**My test skips straight to the permission screen, or shows no sign-up steps.** Check the starting conditions. The browser must not be logged in to your product. The Claude account must be on the test app's **Test users** list, and its email address must have no account on the test server. Sign-up steps appear only if you built them.

**Users signed in to my product with Claude, but my connector isn't in their Claude.** Signing in to your product doesn't add the connector. On the page that follows sign-in, place a **Connect to Claude** button that links to your listing URL, with your listing's slug in place of `SLUG`:

```text
https://claude.ai/directory/connectors/SLUG
```